**Q: I assumed a compliance review case would contain the flagged conversations themselves. Is that what the object holds?**

No. In the Claude API's beta compliance review endpoints, a case (type `BetaComplianceReviewCase`) is a record of an organization's messages that Anthropic flagged and sent to that organization to review. The record identifies those messages by ID only, and the message content is not included. When you call Respond to Review Case (`POST /v1/compliance/review/cases/{case_id}/respond`), the case object that comes back lists the messages under `transcripts`, each with an `item_id`, without any of their text.